**Will client-side fallback cover my Managed Agents sessions?**

*I figured the SDK's refusal retry works for everything Claude, agents included. Also, is it generally available?*

It is narrower than that. Client-side fallback, the SDK middleware that sends a refused request to the next model in a list you provide, works only on the Messages API. Managed Agents doesn't have it, so a refused turn there has to be handled without this middleware.

The feature is in beta, on select models, and the model list depends on the platform. The middleware handles calls to the SDK's beta Messages methods, which in Python means calls such as `client.beta.messages.create` and `client.beta.messages.stream`.